The `value` field in the clinical-note-extract skill (Anthropic's anthropics/healthcare repository) holds what the clinical note states for a schema variable. Numbers are parsed, dates are kept at the precision the note gives, and strings are trimmed. The skill forbids extrapolating precision and forbids converting units. When the note offers one or more clear candidate passages, an entry is emitted for the best one, or for each of them if the field is `multivalued`.